The `PermissionRequest` variant of `hookSpecificOutput` in the TypeScript Agent SDK must include a `decision` object, which has two shapes. With `behavior: "allow"`, it can add `updatedInput` (a `Record<string, unknown>`) and `updatedPermissions` (a `PermissionUpdate[]`). With `behavior: "deny"`, it can add a `message` string and an `interrupt` boolean. This nested object is separate from the top-level `decision` string of `SyncHookJSONOutput`.

```typescript
const output: SyncHookJSONOutput = {
  hookSpecificOutput: {
    hookEventName: "PermissionRequest",
    decision: { behavior: "deny", message: "...", interrupt: true },
  },
};
```